**Pointing Claude Desktop at a status line program**

To tell Claude Desktop on third-party (3P) which installed program supplies the organization text above the message box, give it a full path and nothing more. Arguments and shell syntax don't belong in the value. For a Windows file such as `C:\Program Files\Example\status-line.ps1`, JSON requires every backslash to be written twice, while a macOS or Linux path such as `/opt/example/bin/status-line` goes in unchanged. The path is the value of `command`, inside the `sessionStatusLine` key:

```json
{ "sessionStatusLine": { "command": "C:\\Program Files\\Example\\status-line.ps1" } }
```